Claiming sessions from a self-hosted environment and then executing their tool calls is the work that keeps a self-hosted sandbox going in Claude Managed Agents. A self-hosted sandbox is one on your own infrastructure. A developer using Python, TypeScript or Go can find a component for this job in the matching SDK, and the `ant` CLI includes one too. These components are the prebuilt self-hosted workers.